A language-learning company serves students from several AWS regions and builds its AI features on Amazon Bedrock. It wants a strong model for essay feedback and a second one for vocabulary drills, and it wants to turn them on without waiting for an invitation.

Claude in Amazon Bedrock opened to all Amazon Bedrock customers on April 16, 2026. Claude Opus 4.7 and Claude Haiku 4.5 became available self-serve from the Bedrock console, through the Messages API endpoint at this path:

```
/anthropic/v1/messages
```

Coverage at that date was 27 AWS regions, with both global and regional endpoints. The company can get both models from the Bedrock console, send essay feedback to Claude Opus 4.7 and drills to Claude Haiku 4.5, and choose a global or regional endpoint for each deployment.